**I'm sketching our Claude org chart before integrating the Compliance API. What boxes do I draw?**

For a Claude Enterprise tenant, put one box at the top: the parent organization, the top-level container that centralizes identity. A tenant has exactly one. Under it, draw the linked organizations, which come in two kinds. In claude.ai organizations, users chat and store content. In Claude Console organizations, users manage Claude API workloads.

If you find a Claude Console organization with no parent, draw it off to the side, unconnected. That is a standalone organization. It is not part of a Claude Enterprise tenant, and it uses Admin API keys with the Compliance API.